A logistics company wants Claude to reach the shipment-tracking tools that run inside its private network. Nadia, the developer, drafts a firewall ticket asking for a public port so that requests can come in, and she expects a long review.

She can drop that request. With MCP tunnels in Claude Enterprise, the tunnel stack (the components that she deploys, including the tunnel client, the setup component and the proxy) requires no inbound firewall rules. It needs two things from the network: DNS and a defined set of outbound connections.

Her revised ticket asks for working name resolution and outbound access. That includes TCP 443 from `tunnel-client` to `elm.relay.anthropic.com` and `maple.relay.anthropic.com`, TCP 443 from `setup` to `api.anthropic.com`, paths from `mcp-proxy` to her MCP servers, and access to the install and verification hosts.